Mechanics at a repair shop will soon ask a Go helper which brake pads fit a car, with Claude calling a parts-lookup function while its answer prints. The developer has the lookup function and the request ready, yet isn't sure how to hand both over or where a cap on rounds belongs.

In the Claude API Go SDK, the constructor for the beta streaming tool runner, which builds each message and runs its tool calls, accepts two arguments. First comes the `[]anthropic.BetaTool` slice. Second comes an `anthropic.BetaToolRunnerParams` value. The request is nested inside it, in the `BetaMessageNewParams` field, next to `MaxIterations`:

```go
// tools: []anthropic.BetaTool, params: BetaMessageNewParams
runner := client.Beta.Messages.NewToolRunnerStreaming(
    tools,
    anthropic.BetaToolRunnerParams{
        BetaMessageNewParams: params,
        MaxIterations:        5,
    },
)
```

The 5 is an example value. No context is passed at construction; it is supplied afterwards, when iterating with `runner.AllStreaming(ctx)`.